Aiko reviews a colleague's pull request for a museum's cataloguing scripts. The code calls `query()` from the Python Agent SDK with only a prompt, and she wonders whether required settings were forgotten and whether input could be fed in as a stream later.

Nothing is missing, because `query()` has three parameters and two are optional. `prompt` is the input, given either as a string or as an `AsyncIterable[dict]` for streaming mode, so streamed input goes through the same parameter. `options` is an optional `ClaudeAgentOptions` configuration object, and when it is None it defaults to `ClaudeAgentOptions()`. `transport` is an optional custom `Transport` for communicating with the CLI process, and its default is None.

A call such as `query(prompt="Describe the catalogue format")` is therefore complete. Her colleague adds `options=` only when the defaults need changing.